**We run CI on GitHub Actions and use workload identity federation with the Claude API. Are there special requirements for the rule's match conditions?**

Yes. GitHub Actions is one of the well-known shared issuers, along with GitLab, Buildkite, Terraform Cloud and Google. A federation rule on any of these issuers must constrain tenant identity, and it can do so in one of three ways:

- an identity-bearing claim
- a tenant-pinning subject prefix, such as `repo:YOUR_ORG/...`
- a CEL condition that references one of those identity claims, for example `claims.repository_owner`

The constraint goes in the rule's `match` object, which the beta Update Federation Rule endpoint (`POST /v1/organizations/federation_rules/{federation_rule_id}`) replaces as a whole when you set it.